**Q: I've already written tools and resources for my Python MCP server. Do prompts need some separate registration system?**

They don't. In a Python Model Context Protocol (MCP) server, prompts (pre-written instruction templates that clients can use) follow a decorator pattern similar to the one you used for tools and resources. Put `@mcp.prompt` with a `name` and a `description` directly above the function that builds the prompt:

```python
@mcp.prompt(
    name="format",
    description="Rewrites the contents of the document in Markdown format."
)
def format_document(
    doc_id: str = Field(description="Id of the document to format")
) -> list[base.Message]:
    # Return a list of messages
```

The decorator carries the prompt's name and description, while the function body assembles the messages and returns them. In this example the prompt is named `format` and the function is `format_document`.